**Q: New to this. I'm setting up telemetry export for Claude Desktop on 3P with an HTTPS collector. Will any certificate do?**

It has to be one that the devices trust. When `otlpEndpoint`, the key that holds your OpenTelemetry collector's address, is an `https://` address, the collector must present a TLS certificate that the device's operating system trusts. The reason is how Claude Desktop on third-party (3P) delivers the data: each device opens its own connection to the collector.

After setup, restart the app, send a message, and look at the collector's request logs. When the collector can't be reached, the app keeps working and drops the affected telemetry batches without showing an error, except to a user whose rating of a reply fails.